**Mid-conversation system messages are append-only**

Mid-conversation system messages (`role: "system"` entries within `messages`, Claude Messages API) should stay untouched once sent. A changed instruction is a new message at the end, with the old one left in place:

```json
{ "role": "system", "content": "Switch from metric to imperial units for the rest of the session." }
```

Editing or removing a sent one invalidates the prompt cache from that point on. On models with preserved thinking it also invalidates every later thinking block, and the request can get a 400 error. One-turn guidance is sent turn-scoped from the start (`clear_at: "next_user_message"`, beta `mid-conversation-system-clear-at-2026-08-21`) and left in place.